**`plugin_ids` and its SDK spellings**

`plugin_ids` is where the Claude Tag API (beta, Claude Enterprise organizations only) keeps the plugins of a Bundle. Four SDKs spell the field differently:

| SDK | Field |
| --- | --- |
| Java | `pluginIds` |
| C# | `PluginIds` |
| PHP | `pluginIDs` |
| Go | `PluginIDs` |

To look up your organization's plugin IDs, call the Plugins API, which returns them as a paginated list. Organizations with HIPAA readiness enabled can't use the Plugins API.